**Q: New to this. `doctor` on our Claude Enterprise MCP tunnel client doesn't show our proxy in any `path` line for a `relay.anthropic.com` host. Where do I even look?**

Look at two settings on the tunnel client: the forward proxy's address and `NO_PROXY`.

1. Set the forward proxy's address for the tunnel client. On Helm, it belongs under `tunnel.client.extraEnv`.
2. Remove any `NO_PROXY` entry that matches the hostname.
3. Apply the change to the tunnel stack.
4. Run `doctor` again.

You're done when each of the two `relay.anthropic.com` hostnames has a `path` line naming the forward proxy and an `auth` line starting with `OK`. Until then, don't close the direct route to Anthropic, because a client without the address depends on it.